**Q: New to this. We have a connector as well as a website. Does Sign in with Claude need a totally different implementation for the connector?**

No, the two share a foundation. After you create the OAuth app in the Claude Console, you write the code that sends users to Claude and signs them in. That code can start from your app or website, or from your connector. Letting people sign up from a connector builds on the same steps that an app or website uses to sign users in, so learn those steps first and then add the connector part.

If the product and the connector use different redirect URIs, register the second one on the app's **Settings** tab and click **Save changes**. Sign in with Claude is a beta service whose endpoints and parameters can change.